"Anything except declined counts as a yes," reads a comment in the gating code of a fleet-maintenance assistant. That rule is too loose. The company's end customers (its business clients) apply directly to Anthropic for zero data retention (ZDR) on Covered Models, and one value alone signals approval. In the Claude API user profile, retrieved by ID, the field is `programs.efs.features.data_retention_exemption.status`. An approved end customer looks like this:

```json
{
  "programs": {
    "efs": {
      "features": {
        "data_retention_exemption": {
          "status": "active"
        }
      }
    }
  }
}
```

The gate should test for exactly `active` and only then send that client's requests through the workspace with ZDR. Every other value, and a response with no status at all, means the requests remain in the workspace with 30-day retention.